Python code that uses prompt caching with the Claude API calls the regular messages method, with no beta namespace in the path:

```python
client.messages.create(**params)
```

Older examples reached the feature through a beta prefix, written as `client.beta.prompt_caching.messages.create(**params)`. Copying such an example, or keeping that line after upgrading the Anthropic Python SDK, is the typical cause of this message: `AttributeError: 'Beta' object has no attribute 'prompt_caching'`. Swapping the beta call for the one shown above resolves it.